**Sending thousands of product descriptions in one call**

Priya runs the catalog for an online furniture shop and needs Claude to rewrite 8,000 product descriptions. Her script loops over the products, sends one request, waits for the reply and moves on, and it has to stay running the whole time.

The Message Batches API on Claude Platform fits this job because it processes multiple Messages API requests at once. Priya creates a Message Batch, a group of individual requests to create a Message, by sending them together to the Create a Message Batch endpoint (beta):

```
POST /v1/messages/batches
```

The body carries a `requests` array with one entry per product. Each entry is a Message creation request with its own `custom_id` and `params`. Processing begins immediately, and a batch can take up to 24 hours to complete.